Kenji, a backend developer, keeps a release-notes routine on his laptop that works well from the terminal with the Claude Code CLI. He opens Claude Cowork, asks for release notes, and gets output that ignores his steps entirely.

The cause is where the routine lives. It's a skill, a written set of steps for a task, and it exists only in his `~/.claude` directory. Cowork doesn't read the Claude Code CLI's `~/.claude` directory on the machine. It loads the connectors, skills, and plugins enabled for the user's claude.ai account, and it syncs them at session start.

To fix this, Kenji adds the skill in **Customize** (claude.ai/customize), or in **Plugins** or **Explore** if his sidebar shows one of those instead. A plugin that exists only in `~/.claude` has to be added the same way before Cowork can use it.